Authenticating requests to Claude models on the Claude API is the job of the regular Claude API key, whose value starts with `sk-ant-api03-...`. That job does not extend to the Compliance API. A developer who has only this key in an application's configuration cannot call `/v1/compliance/*` with it and needs a different credential: either a Compliance Access Key or an Admin API key. The exceptions are Claude Models on Google Cloud (Anthropic managed) and Claude Platform on AWS, which use platform credentials.